An engineering manager at a ticketing startup is writing a short guide for her team. She wants to say when people should turn to a structured troubleshooting session with Claude, and she needs concrete signals to list.

The debug skill in the Engineering plugin, published in Anthropic's knowledge-work-plugins GitHub repository, states its own triggers in its description. It is meant to be triggered in these cases:

- Someone has an error message or a stack trace.
- Someone says a phrase such as "this works in staging but not prod" or "something broke after the deploy".
- Behavior diverges from what is expected and the cause isn't obvious.

The last case carries two conditions together: the behavior is unexpected, and its cause is unclear. Her guide can list all three cases and add that the skill is invoked as `/debug`, followed by an error message or problem description.